To test her billing parser, the developer of a debate-practice app needs a realistic fixture: a response where `claude-fable-5` refused and another model answered. Server-side fallback, in beta on the Claude API with the header `server-side-fallback-2026-07-01`, reports that case like this, where `FALLBACK_MODEL_ID` stands for the answering model:

```json
{
  "usage": {
    "input_tokens": 412,
    "output_tokens": 264,
    "iterations": [
      {
        "type": "message",
        "model": "claude-fable-5",
        "input_tokens": 535,
        "output_tokens": 0,
        "cache_read_input_tokens": 0,
        "cache_creation_input_tokens": 0
      },
      {
        "type": "fallback_message",
        "model": "FALLBACK_MODEL_ID",
        "input_tokens": 412,
        "output_tokens": 264,
        "cache_read_input_tokens": 0,
        "cache_creation_input_tokens": 0
      }
    ]
  }
}
```

The declined attempt comes first, with type `message`, 535 input tokens and no output. The answering attempt follows with type `fallback_message`, 412 input tokens and 264 output tokens. Her test should assert that the top-level counts equal 412 and 264, matching the second entry. The 535 tokens appear only inside `iterations`.